**Briefing for Administrators: Access and Scope in the Motley AI Plugin**

*Subject.* Motley AI is a plugin offered in the Claude marketplace. It lets Claude work with a business database through a semantic layer, which is a governed set of shared metric definitions, dimensions and table relationships. This briefing covers what the plugin requires, what it reaches and who can change it.

*Account requirement.* A Motley account is required. An organization can connect its own database, and demo data is available for anyone who wants to try Motley instead.

*Reach into data.* Motley's listing makes two statements about scope. Motley reads only the data sources that the organization connects, and it does not change the data in the organization's databases.

*Who edits definitions.* Building and curating the semantic layer involves describing tables, defining metrics (the listing's examples are revenue and active customers) and verifying those metrics against real questions. Editing semantic definitions is limited to the editor role. These two rules concern different things: definitions in the semantic layer can be edited by someone with that role, while the data in the databases is, by the listing's account, left unchanged.

*Tool surface.* The plugin provides 13 tools: `create_model`, `delete`, `edit_model`, `get_identity`, `inspect`, `list_resources`, `query`, `report_feedback`, `resolve_feedback`, `save_memory`, `search`, `show_feedback` and `show_session`.